To bind an external OIDC identity to Anthropic through Terraform, a rule must say which verified JWTs it accepts. Naming only an audience is not enough: the rule needs a `claims` map, a `condition` expression, or a `subject_prefix` that is more than a wildcard-only value like `*`. These three, together with `audience`, are the four optional attributes of the `match` block on `anthropic_federation_rule` in the Anthropic Terraform provider. All are strings except `claims`, which is a Map of String.

```terraform
match = {
  claims = {
    event_name          = "push"
    ref                 = "refs/heads/main"
    repository_id       = "123456789"
    repository_owner_id = "987654321"
  }
}
```